**How do I disconnect a Slack workspace when Claude Tag is read-only?**

*claude.ai refuses because read-only mode is on, so I figured I'd call the Claude Tag API. Which endpoint do I use?*

None exists for that. Disconnecting a Slack workspace is among the changes that Claude Tag read-only mode refuses and that the Claude Tag API (beta, Claude Enterprise only) can't make either. An organization owner has to turn the mode off, on the **Advanced** tab of Claude Tag's **Slack** page in claude.ai, before the workspace can be disconnected. Plan for that window: with the mode off, it blocks no manual changes at all, and that lasts until an owner switches it on again.